**Matching a need to a Managed Agents feature**

Developers usually arrive with a goal and not an event name. These four goals each map to one part of Claude Managed Agents (beta on the Claude API, Amazon Bedrock, Claude Platform on AWS and Claude Models on Google Cloud (Anthropic managed)).

**"I have a `self_hosted` environment and don't want to write the worker myself."** Use a prebuilt worker. It is set up through flags on the `ant beta:worker` CLI command, along with environment variables, filesystem paths and options on the SDK helpers.

**"I want to know how long each model call took and how many tokens it used."** Read the span events, markers that surround activity for timing and usage tracking. A model inference call begins at `span.model_request_start` and completes at `span.model_request_end`, whose `model_usage` field (`modelUsage` in Java and PHP, `ModelUsage` in C# and Go) holds the token counts.

**"I want to show a response while it is being written."** Open the stream with the `event_deltas` parameter, on either a session-level or a per-thread connection. Without the opt-in, the server sends no previews. Previews are unsuitable as a record, because they never enter the session's event history.

**"I want an alert when a workflow run fails or is never allowed to start."** Watch for `workflow_run.error`, which arrives on the session's stream if the agent has dynamic workflows turned on. For a run that ends in error, it precedes `workflow_run.status_ended`. A `null` value in `workflow_run_id` shows that no run was created.